A company can lose a large share of its starting annual recurring revenue (ARR) to churn and still report retention above 100%, provided expansion is strong enough to cover the loss. For that reason two measures should always appear together: the share of beginning ARR kept without counting expansion, called gross retention, and the share kept with expansion counted, called net retention or NDR. The definitions and the warning belong to `unit-economics`, Anthropic's skill for analyzing private equity targets in the private-equity plugin of anthropics/financial-services.